A warm prompt cache and valid thinking blocks on Claude Mythos 5.2 both follow from one habit: never altering turns that were already sent. Applications that assemble `messages` in their own code can't assume they do this. They should test for edits to earlier turns using `claude-mythos-5-2`, correct each `prefix_binding_mismatch` entry reported, and from then on keep the conversation history append-only.